**Editing a tool's arguments or running it twice in Claude Code**

Two needs come up in Claude Code mods: adjusting what a tool is asked to do, and giving a failed tool a second attempt. Both are handled inside a `tool.call` hook. For a retry, the hook checks the first result for `isError`, runs the tool once more, and returns what that run produced. For an adjustment, it hands on a copy of the event with different arguments. Either way the function involved is `next`.

```javascript
on('tool.call', { tool: 'Bash' }, async ($, e, next) => {
  return next({ ...e, command: e.command.trim() })
})
```